# Worked example: mapping a project to course lessons

A developer plans an assistant that answers questions about a set of product manuals, using Claude on Vertex AI. She lists her requirements and looks each one up in the Claude Academy course "Claude with Google Cloud's Vertex AI".

**Step 1: get a conversation running.** "Accessing Claude with the API" holds the lessons on accessing the API, Vertex AI setup and making a request. For a chat interface she marks multi-turn conversations, system prompts and response streaming. The same module also treats temperature, controlling model output and structured data.

**Step 2: find relevant passages in the manuals.** This leads to "Retrieval Augmented Generation" (RAG). She plans to study text chunking strategies and text embeddings before the lessons on the full RAG flow and its implementation. The module then continues with BM25 lexical search, a multi-index RAG pipeline, reranking results and contextual retrieval.

**Step 3: let the assistant call her own function.** "Tool use with Claude" teaches tool functions, tool schemas, handling message blocks and sending tool results, followed by multi-turn conversations with tools and using multiple tools. Four more lessons cover the batch tool, tools for structured data, the text edit tool and the web search tool.

**Step 4: handle references and diagrams.** Citations and image support are both lessons in "Features of Claude". Extended thinking and prompt caching, including the rules of prompt caching, belong to that module too.

She also notices that structured data appears twice: once in the API module and once, done with tools, in the tool use module.